Whenever another department at the university wants Claude to use the library's search gateway, the admin, Oskar, opens the connect dialog and pastes the same address in again. It works, but sometimes he gets a message about too many checks.

Claude Tag's **Federated agent access** page has a direct route for a gateway that is already registered. In the **Gateways** table, Oskar finds the gateway's row and clicks **Add to bundle**, which reads **Add to another bundle** on a row already in one. A bundle holds connections and is applied wherever they should be used. His paste habit takes a detour: entering a registered address normally reruns the connection check without changing the stored result, then moves on to the bundle step. Each rerun counts toward the organization's check limit unless **Skip the check** is selected.